The `thinking` field of a Claude API request, written `Thinking` in the C# and Go SDKs, is optional for Claude Sonnet 5.6. Leaving it out gives adaptive thinking, and so does setting it explicitly:

```text
thinking: {"type": "adaptive"}
```

Both forms lead to the same mode. The field can't be used to turn thinking off, because Claude Sonnet 5.6 applies adaptive thinking to every request that it runs.